Batch processing is the Claude Platform option to consider in place of streaming when timing is not urgent. It works asynchronously and is built for large volumes of requests. Streaming through the Messages API delivers a response incrementally as it is produced, while batch processing is meant for cases where real-time responses are not needed.